# Prompt Review: Asking Claude for a Board Visualization Suite

A nonprofit staff member uploads a CSV to the Claude app and drafts this prompt:

```
Here is our program data. Make some charts for a meeting.
```

**Comment 1: Describe the data and the deliverables.** The sample prompt in Claude Academy's "Visualize program data" use case lists the CSV's programs and columns, then names two outputs: an Excel dashboard with multiple analysis sheets and a PowerPoint presentation of 8-10 slides. The draft does neither.

**Comment 2: Name the audience.** "A meeting" could mean board members, funders or staff. That choice shapes the complexity and emphasis of the visuals. Claude also benefits from knowing what decisions the charts will inform and what patterns to surface. The sample prompt says that the board cares most about satisfaction, completion rates and learning outcomes.

**Comment 3: Direct the design.** Without guidance, Claude's files look professional but conservative. When visual impact matters, specify color palette, typography and hierarchy. Wording such as "consulting-grade quality" or "portfolio-worthy execution" activates higher design standards. The sample prompt requests consulting-firm quality with colors that are professional but warm.

Revised prompt:

```
The CSV has quarterly enrollment, completion rates, satisfaction
scores and pre/post-test averages for six programs. For our board,
create a multi-sheet Excel dashboard and an 8-10 slide PowerPoint.
The board cares most about satisfaction, completion rates and
learning outcomes. Use consulting-grade quality and professional
but warm colors.
```

**Comment 4: Plan for revisions.** Even a good prompt produces a foundation to refine. Follow up with targeted requests, such as "Include margin notes explaining what each metric means."